A larger model and a higher effort level both appear on the list of Claude API latency levers that cost money. They sit in the same group as fast mode, pre-warming and hedged requests, and they are handled the same way. Before either move is measured, today's cost per task is stated together with what the move would add, priced from current documentation. If the application's owner has already set a cost limit, the report says whether the move fits within it and at what price.